Teams that want to manage their own keys for Claude Code data at rest have an option on two third-party model providers. AWS KMS supplies customer-managed keys on Amazon Bedrock, where encryption otherwise uses AES-256 with keys that AWS manages. Customer-managed encryption keys, abbreviated CMEK, are offered on Google Cloud's Agent Platform, where encryption otherwise relies on keys that Google manages.